The code execution tool on the Anthropic API, which lets Claude run Python code in a sandboxed environment, came with a free daily allowance when Anthropic announced it on May 22, 2025. Organizations received 50 free hours of usage per day. Additional usage beyond that allowance cost $0.05 per hour per container.